Photographer Jonas wrote an MCP tool in Python that copies large files from a shoot to an archive drive. To keep Claude Code waiting, he added a check-in after each file, and his draft sends the number of files remaining: 9, then 8, then 7.

The count runs the wrong way. In the MCP Python SDK, the argument to `await ctx.report_progress(...)` is a number showing how much work is done so far, and it must go up with every call. For copying, that means 1 after the first file, 2 after the second, and onward. Either an integer or a decimal works. Here `ctx` is the tool's `Context` parameter, and the tool is defined with `async def`.

```python
# Inside the async tool, which has the parameter ctx: Context
copied = 0
for path in paths:
    await copy_to_archive(path)  # Jonas's own function
    copied += 1
    await ctx.report_progress(copied)
```